**Update Bundle Credential (Claude Tag API, beta)**

Update Bundle Credential changes a credential held by a Claude Tag Bundle. The credential keeps its identifier, omitted fields stay unchanged, and a refusal of any field means that no field is stored.

```
POST /v1/organizations/claude_tag/bundles/{bundle_id}/credentials/{credential_id}
```

The request must include the secret in two cases: when the update lets the credential match requests that it did not match before, and when it changes a setting in `auth`. A credential whose `read_only` is true is changed in claude.ai.